**DIY summarizing instead of a beta feature: what's the catch?**

*I've rolled my own history summaries for years. Any reason it won't work with Claude?*

It remains an alternative to Claude API compaction and needs no beta header or parameter. You write the summarization call, its prompt and the history rewrite, then send the summary as a message of your own. Your code can keep recent turns word for word and run in the background. The catch applies to models with preserved thinking: the thinking in any turns you keep fails the prefix check. This route therefore fits when you already run a summarizer and it replaces the whole history with the summary. To keep recent turns with their thinking, use compaction on demand (beta), which allows that under certain conditions.